**Q: Who does the National Domestic Workers Alliance actually represent, and how big is that group?**

A: The National Domestic Workers Alliance (NDWA) represents nannies, house cleaners, and home care workers. Anthropic's customer Q&A with the organization puts this workforce at an estimated 2.2 million people. These workers often do their jobs in isolation. They have no HR department, and they have few of the protections that other workers take for granted. Co-founder and President Ai-jen Poo told Anthropic that NDWA was founded to uplift the dignity and value of the people who work inside homes providing caregiving and cleaning, work she described as some of the most undervalued and insecure in the entire economy.